**What summarized thinking showed in the Claude Cookbook weather example**

Summarized thinking, requested with `thinking={"type": "adaptive", "display": "summarized"}`, returns a summary of Claude's reasoning. In the Claude Cookbook's weather example it revealed how Claude Sonnet 5.5 read the mock tool result `{'temperature': 65, 'condition': 'Rainy'}`: the model remarked that the data was sparse, with no forecast details or timing. Its final answer advised moving the Paris dinner indoors and listed what the tool could not supply, including an hourly forecast, rain chances and wind.